**Porting guide: behaviors to preserve when rewriting the Claude `ChatBot` class**

In Anthropic's customer support agent example, the Streamlit interface is Python-only, while the `ChatBot` class can be ported to any language. The Python version serves as the specification.

**Construction.** The module `chatbot.py` takes `IDENTITY`, `TOOLS`, `MODEL` and `get_quote` from `config`, `Anthropic` from `anthropic`, and `load_dotenv` from `dotenv`. The constructor builds the client without arguments and keeps the session state, the object that holds the message history.

**A single API method.** Every request passes through `generate_message`, which converts any exception into a value:

```python
class ChatBot:
    def __init__(self, session_state):
        self.anthropic = Anthropic()
        self.session_state = session_state

    def generate_message(self, messages, max_tokens):
        try:
            response = self.anthropic.messages.create(
                model=MODEL,
                system=IDENTITY,
                max_tokens=max_tokens,
                messages=messages,
                tools=TOOLS,
            )
            return response
        except Exception as e:
            return {"error": str(e)}
```

Here `MODEL` is `"claude-opus-5-6"`, `IDENTITY` is the system prompt and `TOOLS` is the list of tool definitions.

**Handling input.** `process_user_input(user_input)` stores the message before calling the API. It appends `{"role": "user", "content": user_input}` to `session_state.messages` and sends the entire history with `max_tokens=2048`. When the result contains `"error"`, the method returns `f"An error occurred: {response_message['error']}"` to its caller.

**The tool branch.** A response whose last content block has type `"tool_use"` is a request for the application to run something. The port should keep this order:

1. Run the tool named in `tool_use.name` with the arguments in `tool_use.input`.
2. Append the response's complete `content` as an assistant message, not only its text.
3. Append the tool's result.
4. Call the API a second time to get the reply that the customer reads.